Inscribe's AI Risk Agents are a suite of tools for banks and fintechs in which Claude handles three risk management tasks, according to Anthropic's case study. For fraud detection, Claude analyzes patterns and anomalies in application data to flag potential fraud. For document verification, it authenticates financial documents, which reduces manual review time. For risk analysis, it summarizes complex financial data and provides nuanced risk assessments. No particular Claude model version is named.